The webhook subscription note in the Zoom plugin's "Meeting + Webhooks + OAuth Refresh Orchestration" guide separates two things. The receiver implementation lives in the app's own code, while the actual Zoom event subscription is configured at the Marketplace app level. The guide, part of the partner-built Zoom plugin for Claude, also warns against modeling subscription enablement as a per-request runtime API step, with one exception: when Zoom exposes a product-specific admin API for that exact surface.